A swimming pool's manager wants to approve each step while `claude-opus-5-6` updates a desktop timetable program. The developer's driver class, `MyDesktop`, is finished, but he expects to write tool schemas and cleanup code around it.

With the beta computer toolset in Claude's Python SDK, an instance of a `BetaAbstractComputerToolset20260801` subclass is a context manager and goes straight into the `tools` list of the tool runner, which runs the agentic loop:

```python
from anthropic import Anthropic

client = Anthropic()
with MyDesktop(
    display,
    confirm=lambda context: ask_user(f'Allow the "{context.member}" tool?'),
) as desktop:
    runner = client.beta.messages.tool_runner(
        model="claude-opus-5-6",
        max_tokens=1024,
        tools=[desktop],
        messages=[{"role": "user", "content": "Open the Saturday timetable."}],
    )
    for message in runner:
        print(message)
```

`display` is his own wrapper around whatever controls the desktop, and `ask_user()` is his own function that asks a person. Since `MyDesktop` implements `type` and `key` and leaves them on, `confirm` is required.